**Out of the box, how big can dynamic workflows get for one session? Self-hosted Claude Managed Agents, nothing tuned.**

Four defaults set the size, two for the session and two for each run.

For the session:
- `workflows.max_open_runs` allows 10 workflow runs open together.
- `workflows.max_live_threads` allows 128 workflow agents at once, counted across all of those runs.

For each run:
- `workflows.max_live_threads_per_run` allows 64 agents at once.
- `workflows.max_agents_per_run` allows 1000 agents started in total.

Read the per-run and per-session numbers together. Two runs with 64 agents each already fill the session's 128, so ten open runs can't all reach their own ceiling of 64 at the same moment.